Aisha is building a podcast show-notes generator. She signed in to the Claude API with `ant auth login` and never created an API key. A teammate shared a cURL snippet that uses an `x-api-key` header, and she has nothing to put in it.

She doesn't need a key for this. The `ant` command-line tool prints her sign-in's access token with `ant auth print-credentials --access-token`, and that token goes in an `Authorization` header as a bearer token, replacing `x-api-key`:

```bash
curl https://api.anthropic.com/v1/messages \
  -H "content-type: application/json" \
  -H "Authorization: Bearer $(ant auth print-credentials --access-token)" \
  -H "anthropic-version: 2026-10-21" \
  -d '{
    "model": "claude-opus-5-6",
    "max_tokens": 1000,
    "messages": [
      {"role": "user", "content": "Suggest a title for an episode on urban gardening."}
    ]
  }'
```

Only that one header changes. The Messages API URL, the `content-type` and `anthropic-version` headers, and the JSON body match the API key version.